The Taplio plugin for Claude, which lets a user run a LinkedIn account by talking to Claude, comes with account requirements. The user needs a Taplio account, and that account must be on a plan that includes API access. The user's LinkedIn must also be connected. Taplio describes the plugin as running on this account of the user's own.